**Q: I'm documenting our Claude integrations and noticed a naming pattern in the RainFocus connector. Which of its tools have the _load suffix?**

Nine of the tools listed for the RainFocus connector for Claude end in _load, and every one of them starts with get_:

```
get_account_load
get_attendee_load
get_attribute_load
get_attributevalue_load
get_booth_load
get_exhibitor_load
get_meeting_load
get_room_load
get_session_load
```

Their names refer to accounts, attendees, attributes, attribute values, booths, exhibitors, meetings, rooms, and sessions. When copying them into your notes, watch the spelling of get_attributevalue_load, which is all lowercase with no underscore between "attribute" and "value." These nine belong to the 21 get_ tools on the connector's Claude marketplace listing.